**Is 10,000 bytes a hard ceiling for tool data in Compliance API session transcripts?**

It is only the default. In both local sessions (on users' machines) and remote sessions (in the cloud), the Claude Enterprise Compliance API truncates each tool input to 10,000 bytes and each text entry in a tool result to 10,000 bytes. Up to about 1 MiB is available on request. This matters for files, because file contents show up only through these tool calls, and only as text. The two families handle non-text content differently: a local transcript shows a placeholder where it was, and a remote transcript omits it.